**What findings can come out of the Owner's comparison in an MCP tunnel check?**

*Drafting a decision tree for our Claude Enterprise runbook.*

Two findings need a branch, and their order matters because the Owner follows only the first that applies.

1. **An unknown certificate or token**, meaning no cluster or host uses it and no Owner recognizes it. The Owner revokes it, unless the exception for an unrecorded certificate authority (CA) rules that out, and either way responds to a compromised tunnel.
2. **Your own CA was revoked.** Calls fail until it is replaced. New connect tokens are deployed first if a connect token leaked, then the engineer follows "If the CA was revoked."

When both are true, take branch 1. When neither is, return to the step that sent you.